**Factual queries in the internal-investigation skill**

The internal-investigation skill in Anthropic's claude-for-legal employment-legal plugin treats a question like "what did X say about Y" as a factual query. Claude is told to answer from the investigation log's entries and cite their entry IDs. If the log contains nothing on the topic, the prescribed reply is: "I have not seen any information on [topic] in this investigation log ([N] entries reviewed). This may be worth flagging as a gap."